Setting an alert for the ID of a Highly Confidential label is Anthropic's example of what an organization can do with sensitivity label IDs on files uploaded to Claude. No new endpoint is involved: a SIEM, the organization's security information and event management system, reads the IDs from the same feed as the upload events. They sit in a new field on those events in the Activity Feed of Claude's Compliance API.